`"./sample.png"`, a bare relative path, is all that `fs.readFileSync` needs when ES module (ESM) TypeScript code loads an image for a Claude API request from a location relative to the current working directory. No directory prefix has to be computed. Deriving a directory from `import.meta.url` serves a different case, namely paths relative to the script file itself.

```typescript
import fs from "fs";

const imageData = fs.readFileSync("./sample.png").toString("base64");
```